**Q: My console is full of red CORS errors pointing at `log-external-gateway.zoom.us`. Calls in my Zoom Video SDK web app work fine, so I'm guessing I can ignore them?**

That guess is correct. The Video SDK web troubleshooting guide in the Zoom plugin for Claude attributes these errors to the COOP/COEP headers (`Cross-Origin-Opener-Policy` and `Cross-Origin-Embedder-Policy`) blocking Zoom's telemetry. It describes them as harmless: the SDK works fine, the errors don't affect functionality, and the suggested solution is to ignore them. The guide attaches one condition when it discusses repeated errors of this kind. Treat them as noise unless they come with actual join failures or media API failures. Since your calls are working, that condition doesn't apply to you.